"Speed and correct severity grading are the difference between a mechanism that protects people and one that just collects forms." The reasoning behind that line is that a serious community report, if left sitting in a queue or filed as routine when it needed escalation, fails a person who took a risk by speaking up, and a protection issue may go unaddressed. The speaker was Nayid Orozco, Prosper Global's AI Solutions and Delivery Manager, talking about the organization's community feedback mechanism, CARM.